To hide parts of the full-page Zoom interface in a web app, a developer switches on flags that are false by default. The invite button disappears with `disableInvite`, the record button with `disableRecord`, the join audio option with `disableJoinAudio`, and the A/V preview is skipped with `disablePreview`. The meeting number and topic appear by default, since `showMeetingHeader` starts as true. A layout of `'gallery'`, `'speaker'` or `'multiSpeaker'` is chosen with `defaultView`. All are options of `ZoomMtg.init()` in the Zoom Meeting SDK for Web Client View.

```javascript
ZoomMtg.init({
  leaveUrl: 'https://yoursite.com/meeting-ended',
  disableInvite: true,
  disableRecord: true,
  disableJoinAudio: true,
  defaultView: 'speaker',
});
```